**Seeing the MCP Inspector CLI's full flag reference**

To read every flag of the MCP Inspector's CLI client, the scriptable mode for testing Model Context Protocol (MCP) servers, put the mode flag before the help flag: `mcp-inspector --cli --help`. The mode flag is what causes the help request to be passed on to the client. Leave it out, and `-h` or `--help` shows the help of the `mcp-inspector` launcher and exits, and this holds for any position on the line, including after a server's launch command.